An astronomy club's observing planner has a debug view that should print why Claude picked each target. The view shows a long opaque string and no words, and the volunteer developer suspects corrupt responses.

Nothing is corrupt. On the Claude API, the `display` field inside `thinking` controls what a thinking block shows. Many models default to `"omitted"`, which returns the block with a signature and no text. To get readable text, set `display` in the request's `thinking` object:

```json
"display": "summarized"
```

Claude Opus 5.6 and Claude Sonnet 5.6 can still return an empty block with this setting.

The empty blocks already stored in conversations should stay. A thinking block with a signature is valid even without text, and the planner sends it back like any other block.